Two account managers compare notes. Leila asked Claude about a HubSpot deal and it worked straight away, while Omar was shown a Connect prompt.

Their company uses Claude-issued auth, a beta option in Enterprise-managed auth for Claude Team and Enterprise plans, in which Claude signs members in to a connector on the organization's behalf. Leila's experience is the normal one: the connector is already connected the first time a user needs it, with no sign-in page or consent screen.

Matching happens by email address. A user whose Claude email doesn't match an account in the connected service isn't connected automatically and sees the usual Connect prompt, so the email on Omar's HubSpot account is the thing to check.

Before announcing such a connector to the organization, an admin should ask two or three users to confirm that it's connected and to run a real request.